**The key in the password manager won't open the web page**

For months, Adaeze's crop-monitoring backend has called a self-hosted Claude Managed Agents server with the server API key. Today she wants to look around in a browser, so she copies the key and opens the server's address.

The key won't get her in. The console, which is the webpage that the server serves at its API address, doesn't accept the server API key. People sign in through their identity provider: Adaeze clicks **Continue with SSO** and logs in there.

If the console tells her that logging in isn't set up on this server, then sign-in hasn't been configured yet. An administrator sets it up once. That job covers single sign-on with the terminal login, HTTPS in front of the server, and adding the console's address to the application registered in the identity provider.